**Four-part `messages` layout for a restated setting**

`messages` takes this sequence when you restate an instruction, effort level or tool change after Claude API compaction (beta header `compact-2026-09-04`):

1. The compaction block.
2. Kept turns, if there are any.
3. Your new `user` message.
4. The `role: "system"` message with the restatement.

Later requests leave those entries unchanged and add new turns after the system message. On preserved-thinking models such as `claude-opus-5-6`, placing the system message before or between the kept turns invalidates every kept thinking block that comes after it.